A profile in the openshell-policy quickstart of anthropics/claude-quickstarts holds the policy files for one kind of agent. It consists of `policy/profiles/<name>/ceiling.yaml`, which sets the most network access the agent's sessions may hold; `task.md`, one paragraph on what the agent does, which the Claude reviewer reads; and `policy.yaml`, which starts empty as `network_policies: {}`. After every edit, sign it and then check it:

```sh
make sign PROFILE=<name> KEY=<file> SIGNER=<you@corp>
make check
```